**Q: I've set up allow rules for Claude Code Action, so I assume nothing outside that list can ever run. Correct?**

Not with the default settings. The Claude Code Action documentation says the action gives Claude no tools for the operations it lists under "What Claude Cannot Do", such as approving pull requests. It adds a caveat, though. In auto mode, which is the default, a tool call outside your allow rules (the rules stating which tool calls you permit) can still run if the safety review passes it. Your allow rules are therefore not a hard boundary in auto mode. To enforce a strict list of allowed tools, set this permission mode:

```
--permission-mode acceptEdits
```